# Three names in a SPIRE deployment, and what Anthropic does with each

SPIRE, the open-source reference implementation of the SPIFFE workload identity standard, issues signed JWTs called JWT-SVIDs. A workload can present one to Anthropic's token-exchange endpoint through Workload Identity Federation (WIF) to authenticate to the Claude API. Three names are involved, and they are easy to confuse.

**The trust domain**, for example `spiffe://prod.example.com`, scopes the token's `sub` claim. It is the first part of every workload identity, which has the form `spiffe://<trust-domain>/<path>`.

**The issuer URL**, for example `https://oidc-discovery.prod.example.com`, tells Anthropic where to get signing keys. In `discovery` mode, Anthropic compares the token's `iss` claim with a registered federation issuer, then retrieves the JSON Web Key Set (JWKS) by way of that issuer's discovery document. SPIRE Server stamps its `jwt_issuer` setting into `iss` on every JWT-SVID, while the `domains` list of the OIDC Discovery Provider (the helper that publishes the discovery document and JWKS) decides which host serves them. Those two settings have to describe one URL, and you register that URL with Anthropic.

Nothing ties the first name to the second. They are independent, and their hostnames may differ.

**The SPIFFE ID**, for example `spiffe://prod.example.com/ns/inference/sa/worker`, identifies one workload. It comes from a registration entry, which maps the workload's runtime selectors to the ID. Every workload that calls the Claude API needs such an entry, and the ID goes into the `subject_prefix` of the Anthropic federation rule.

Selectors depend on where the workload runs. Outside Kubernetes they are host-level, such as `unix:uid:1000`. A `unix:path` selector exists too, but it works only when the SPIRE Agent's unix workload attestor configuration contains `discover_workload_path = true`.